Claude models that came out before February 2026 (earlier than Claude Opus 4.6 and Claude Sonnet 4.6) lack support for the `inference_geo` request parameter. When a Claude Console organization looks at data residency in the legacy Usage and Cost API, usage of these models therefore appears as `"not_available"`. To select that usage, add this filter to a `/v1/organizations/usage_report/messages` request:

```text
inference_geos[]=not_available
```